**Q: tabular-review vs diligence-issue-extraction. What's the difference?**

Both are skills in the corporate-legal plugin of Anthropic's claude-for-legal GitHub repository, and they produce different things. The `tabular-review` skill extracts data points. It builds a table with one row per document and one column per data point, such as the counterparty, the effective date or the change-of-control term, and each cell carries a source citation or a flagged state. The `diligence-issue-extraction` skill finds issues. The `tabular-review` skill puts the division this way: "`diligence-issue-extraction` finds issues; this extracts data points." Someone who needs the same questions answered consistently across a pile of contracts wants `tabular-review`, and someone looking for the problems in a document wants `diligence-issue-extraction`.